**Prompts reach the advisor as a description of someone else's task**

From the advisor model's position, your system prompt and user messages are quoted context about what the executor model is doing. A remark describing the advisor in the third person is therefore followed much less reliably than a request that speaks to it. For the beta advisor tool (`advisor_20260301`) in the Claude Messages API, the placement that worked best in Anthropic's tests was the user message, added once by the agent framework and retained. An example is `(Advisor: please keep your guidance under 80 words. I need a focused starting point, not a comprehensive plan.)`, a request the advisor can still exceed.